**Our driver intercepts requests and our URL policy is strict. My lead calls container network rules redundant. Who's right?**

The network rules aren't redundant. A deployment of the browser toolset from the Python or TypeScript SDK (beta) still needs an egress policy, a set of outbound limits that the container's network enforces, because each code-level check has a gap. The URL policy reads the URL in a `navigate` call and doesn't see where the name resolves. Interception can't see every request the browser makes; a Playwright route handler, for instance, misses WebSocket handshakes, service-worker requests and redirect hops. An egress policy covers both gaps.

It has a limit of its own. Rules enforced outside the browser's container, such as a cloud firewall, don't see loopback inside it, so they can't stop a page from reaching local listeners.